A backend developer resets his company's desktop assistant, then searches his disk for an old function name and finds full records of his coding conversations still there. His first impulse is to delete the entire folder that contains them.

Those records are Code session transcripts from Claude Desktop on third-party (3P). They're stored in `~/.claude/projects/`, and they stay after a reset unless they're removed separately.

Deleting the whole folder reaches further than he intends. Claude Code in the terminal and standard Claude Desktop also use `~/.claude/projects/`, so removing it deletes their transcripts too. Because he works in Claude Code from his terminal every day, he should decide whether he can lose that history, and copy out what he needs, before he deletes the folder. Conversation history that exists only on his device can't be recovered once it's deleted.